**Q: Isn't a pause permanent until someone unpauses the agent? A teammate says a database restore on our self-hosted Claude Managed Agents server can cancel it, which sounds wrong to me.**

Your teammate is right. Restoring the database takes the server back to the moment of the backup, so every pause and forced stop made after that point is undone. Archives and deletes from after the backup are undone too.

To carry a pause across the restore, keep sandboxes from starting until you have repeated those actions on the restored server. The work needs an administrator's credential and a terminal, set up the same way as for pausing an agent. Sandboxes start only after the pauses, forced stops, archives and deletes are back in place.